An AWS CLI with configured credentials is required to use a Claude plugin that deploys applications to Amazon Web Services. Starting it is a matter of asking in ordinary words. A prompt such as "estimate AWS cost", "generate infrastructure", "host on AWS" or "deploy to AWS" triggers the deploy skill, which is part of the Deploy on AWS plugin.